Kwame is studying for the bar and still has one final left to sit. He does poorly on evidence questions, and he has a stack of his professor's old tests that he has not had time to search for patterns.

For exam preparation, the law-student plugin in Anthropic's Claude for Legal repository offers two commands:

```
/law-student:bar-prep-questions
/law-student:exam-forecast
```

The first gives MBE (Multistate Bar Examination) or essay questions targeted at weak subjects, which suits Kwame's trouble with evidence because the practice goes where he is weakest. The second analyzes past exams to forecast likely emphases, which puts the old tests to use. Its result is a forecast of what is likely to be stressed, drawn from those past exams.